"Where do the network rules go?" asks a developer reviewing setup code for a font foundry's proofing assistant. His colleague wants the Claude assistant to have a cloud-based setup and has been hunting for a network option beside the `Name` field.

In Claude Managed Agents with the Anthropic Go SDK, both choices sit inside the `Config` field of `anthropic.BetaEnvironmentNewParams`, the parameters for `client.Beta.Environments.New`. `Config` is a union struct, `anthropic.BetaEnvironmentNewParamsConfigUnion`, and setting its `OfCloud` field to a pointer to `anthropic.BetaCloudConfigParams` makes the environment a cloud environment. Network settings go one level deeper, in the `Networking` field of `BetaCloudConfigParams`:

```go
Config: anthropic.BetaEnvironmentNewParamsConfigUnion{
    OfCloud: &anthropic.BetaCloudConfigParams{
        Networking: anthropic.BetaCloudConfigParamsNetworkingUnion{
            OfLimited: &anthropic.BetaLimitedNetworkParams{
                AllowPackageManagers: anthropic.Bool(true),
            },
        },
    },
},
```

The nesting runs `Config`, then `OfCloud`, then `Networking`. Here the `OfLimited` variant selects limited networking with package managers allowed.